**Q: Which capabilities do I pass to `zoomSdk.config` for guest mode?**

The Guest Mode example in the Zoom plugin of Anthropic's knowledge-work-plugins repository passes four capabilities: `getUserContext`, `authorize`, `promptAuthorize`, and `onAuthorized`. It imports `zoomSdk` from the `@zoom/appssdk` package and sets `version` to `'0.16'`:

```javascript
import zoomSdk from '@zoom/appssdk';

await zoomSdk.config({
  capabilities: ['getUserContext', 'authorize', 'promptAuthorize', 'onAuthorized'],
  version: '0.16'
});
```

The example makes this `config` call before it detects the user's authorization state with `getUserContext`. Guest mode is the Zoom Apps feature for handling meeting participants who haven't authorized your app.